An IT administrator at a research lab has drafted a one-page runbook for a stolen laptop or a misbehaving account. It says to kill the affected credentials and lock the person out. He wonders whether that is complete for the lab's Specialized Access grant in Anthropic's Cyber Verification Program.

One piece is missing. The Incident Procedure required for Specialized Access is a documented procedure for suspected compromise or misuse of the grant, and it must cover three things:

1. Credential revocation.
2. Seat suspension.
3. Notifying Anthropic.

His draft handles the first two, so he adds a step for telling Anthropic. Related requirements supply the timing: a Specialized Access customer must be able to revoke any compromised credential or identity within 24 hours, and every access level must report suspected breaches or misuse involving the grant within 72 hours, or within 24 hours for a security incident.